**Tutorial: tagging survey answers in bulk and matching each reply to its row**

Imagine a table of free-text survey answers, each needing a sentiment label from `claude-opus-5-6`. The Claude Message Batches API can process them together asynchronously. The task has two halves in TypeScript: sending rows out with an identifier, then joining the replies back on it.

Start by turning every row into a request made of `custom_id` and `params`, and pass the array to `client.messages.batches.create`:

```typescript
import Anthropic from "@anthropic-ai/sdk";

const client = new Anthropic();
const rows = [
  { id: "row-1", answer: "Checkout was quick." },
  { id: "row-2", answer: "The parcel came late." },
];

const messageBatch = await client.messages.batches.create({
  requests: rows.map((row) => ({
    custom_id: row.id,
    params: {
      model: "claude-opus-5-6",
      max_tokens: 16000,
      messages: [
        { role: "user" as const, content: `Label the sentiment: ${row.answer}` },
      ],
    },
  })),
});
```

What comes back is a batch object carrying an `id` and a `processing_status`. Once the batch has finished processing, iterate over its results:

```typescript
const labels = new Map<string, string>();

for await (const result of await client.messages.batches.results(
  messageBatch.id,
)) {
  if (result.result.type !== "succeeded") continue;
  let text = "";
  for (const block of result.result.message.content) {
    if (block.type === "text") text += block.text;
  }
  labels.set(result.custom_id, text);
}
```

The join key is `result.custom_id`, which repeats the `custom_id` of the request that produced the result, so `labels.get("row-2")` returns the label for the late parcel. For a succeeded result, the reply lives at `result.result.message`, and only blocks of type `"text"` supply `block.text`. This loop skips the other three values of `result.result.type` (`"errored"`, `"canceled"` and `"expired"`), so rows absent from `labels` still need attention.